Imagine a SaaS product in which each client company uploads its own Agent Skills through the Claude API. A shared workspace would expose all of those custom Skills to any key that can access it. Hard isolation between clients comes from giving every tenant a separate workspace. If the product runs on Claude Models on Google Cloud (Anthropic managed) or Claude Platform on AWS, study how the provider's IAM grants workspace access first, because IAM is in control on those two platforms.